When Claude Code compacts a conversation and the model's reply comes back without a summary, version 2.1.311 and later usually request the summary one more time before replacing the conversation. That release also narrowed how compaction can be toggled from settings files and from a mod's `$.env.set`. In those two places, switching compaction off works but switching it on again does not, for the variable `DISABLE_COMPACT`.